Neither the Claude Console nor the API gives a customer a way to stop the recording of Anthropic employees' views of its covered prompts and responses. A script that manages an organization's settings therefore has no call for disabling it, and an administrator has no toggle for it. This restriction belongs to Access Transparency, the feature for eligible customers that reports such views as events in the Compliance API Activity Feed.